`body` is the TypeScript SDK option for putting `user_profile_id` into a request when you run an earlier SDK version on Amazon Bedrock `bedrock-runtime`, and C# uses `MessageCreateParams.FromRawUnchecked()` for the same job. Both replace the entire request body. Supply every field of the request along with `user_profile_id`, which attributes the request to an end customer. Keep `model` unchanged, and `stream: true` too if you stream, because the SDK builds the URL from them.